Conductor's evaluation module holds tests that Cresta's agent builder creates from the requirements and edge cases captured during the build phases. With it, users can check whether their agents are performing as intended. Teams can then monitor the workflows that need to work every time as policies, connected systems, and conversation patterns change, and can update an agent without losing the reliability of workflows they have already hardened.